A CLAUDE.md file, the guidance that Claude Code loads at launch, is never finished. Treat it like production code: living text that keeps getting edited and stays under revision. If you cannot justify a line, delete it. Removing such lines keeps the file lean and followable, which matters because every line in CLAUDE.md competes with the others for Claude's attention.